Assessing the impact of a refactor before any change is made, investigating an incident by going through commit history, and auditing code for security patterns are tasks a developer can take on from Claude Code. So are exploring a codebase that is unfamiliar and tracing how a symbol is used across repositories. All five tasks are what the marketplace listing claims for the Sourcegraph plugin, which connects Claude Code to a Sourcegraph instance.